Two days into hand-writing browser control code, the developer of a scholarship-deadline tracker has little to show for it. She asks whether someone has already built this part.

Four partners have. They publish drivers, the code that operates a browser or desktop, for the beta toolsets in Claude Platform's Python and TypeScript SDKs:

| Partner | Toolset |
| --- | --- |
| Browser Use | Browser |
| Browserbase (Stagehand driver) | Browser |
| Daytona | Computer |
| E2B | Browser and computer |

Her tracker reads webpages, so Browser Use, Browserbase, or E2B fits. She sets the driver up as that provider describes and passes the instance as a `tools` entry to the tool runner, with a supported model such as `claude-opus-5-6`.

Before it runs against anything but a throwaway browser, it needs a URL policy, since the SDK otherwise checks no URL. It also needs a browser profile that isn't signed in to accounts she wouldn't hand to Claude.